**Q: I've done migrations like this before and usually delete the old path. In the single-agent-loop-kit as-tool run, was the old `delegate` route to `diagnostics` removed from the code?**

It was hidden from the router, but the code was not deleted. In the as-tool run of the support-desk example in anthropics/single-agent-loop-kit, `diagnostics` left the `delegate` list and the router's prompt in the same change. The old route was therefore already out of the router's sight when v1, the variant with `diagnostics` as a tool, was scored. The dispatch code is still on the branch and would still run `diagnostics` if asked, so the only thing keeping the old route closed is the list the router is shown. The person chose to leave the branch exactly as it was scored.